For a legal summary to be credible and to comply with legal standards, its points have to be properly attributed and cited. A team with that requirement has a reason to consider Claude, which can be prompted to cite all referenced legal points accurately. Needing precise citations in summaries is, for this reason, a key indicator that a large language model such as Claude should handle the summarization.